An eval graded on several metrics needs to say which one its per-split scores reflect. In a hillclimb report on Claude Platform, the optional `summary` object of `state.json` holds `SplitScore` values under `train`, `val` and `test`, with `test` as the headline drawn with confidence interval bars. It can also record a variant id in `best_variant`. The metric id behind the split scores, which also provides the score-by-split chart's title, is `headline_metric`.